**How to verify a Managed Agents webhook in Rust**

A webhook delivery is an incoming request that carries a Claude Managed Agents event to your server. Before acting on one, have the Rust SDK check it. The method is part of the beta surface under `client.beta()`, whose methods add their beta header themselves.

**1. Supply the secret.** Put the webhook signing secret in the environment variable `ANTHROPIC_WEBHOOK_SIGNING_KEY`. A client built with `Client::from_env()` reads the secret from that variable, so the verification call takes no secret argument.

**2. Keep the body untouched.** Capture the request body as it arrived. Verification has to be given the raw request body, so configure your handler to hand over the body itself and not a value it has already parsed and serialized again.

**3. Call `verify`.** Pass the body and the request headers:

```rust
// client: built with Client::from_env()
// body: the raw request body; headers: the request's headers
let event = client.beta().webhooks().verify(&body, &headers)?;
```

This one call does three jobs. It checks the delivery's signature, it checks the delivery's timestamp, and it returns the parsed event. The `?` passes any error up to the caller, so the lines after it run only when verification succeeded.

**4. Work from the returned value.** Because `verify` parses the event for you, the handler has no need to decode the body first. Use `event` for whatever the handler does next.